The 20-image threshold on the Claude API changes how large each image may be. A request with more than 20 images is subject to a stricter limit on every image's width and height. Screenshots of 1920x1080 or smaller fit within it. Computer use screenshots that exceed the stricter limit should be resized before they are first sent. An application that prunes, meaning it removes older screenshots from the history, can instead prune often enough that a request never holds more than 20 images.